Picture a coding agent on the Claude API that receives a request to audit a codebase. In one state it examines the task on its own and then splits the work among parallel subagents without being told to, and it treats each later substantive request the same way. In the other state, that same orchestration tool needs an opt-in for each request. The session-level switch between the two states is what Anthropic's Python example, which runs `claude-opus-5-6`, calls an orchestration mode.